Per-case telemetry is what one eval run of a Claude model × effort cell (a model at a given effort level) reports honestly. It consists of realized thinking tokens, output tokens and tool rounds for each case. The score from that same run has a narrower use: it is evidence of passing or failing. Because sampling alone can swing a single pass by several points, a small score gap between two cells that were each run once does not rank them.